Print the ID of a file right after uploading it, then print the ID on the mounted resource of a new Claude Managed Agents session, and the values differ. Nothing has gone wrong: session creation copies the upload, and the copy is scoped to that session.

```ts
const uploaded = await client.beta.files.upload({ file })
const session = await client.beta.sessions.create({
  /* ... */
  resources: [{ type: 'file', file_id: uploaded.id, mount_path: '/data.csv' }],
})
console.log(uploaded.id)                  // the original
console.log(session.resources[0].file_id) // the copy
```

In this TypeScript example the original is `uploaded.id` and the session-scoped copy is `session.resources[0].file_id`.